After typing out a JSON description of the arguments for a seedling stock lookup, a plant nursery's Go developer cannot find a parameter to pass it to. None exists. In the Anthropic Go SDK, tools for the beta tool runner, which handles Claude's tool use loop automatically, are made with `toolrunner.NewBetaToolFromJSONSchema`. It takes exactly three arguments: the tool's name, its description and a handler function.

```go
type StockInput struct {
    Plant string `json:"plant" jsonschema:"required,description=The plant name"`
}

stockTool, err := toolrunner.NewBetaToolFromJSONSchema(
    "check_stock",
    "Check how many of a plant are in stock",
    func(ctx context.Context, input StockInput) (anthropic.BetaToolResultBlockParamContentUnion, error) {
        return anthropic.BetaToolResultBlockParamContentUnion{
            OfText: &anthropic.BetaTextBlockParam{Text: input.Plant + ": 12 trays"},
        }, nil
    },
)
```

The schema, meaning the description of accepted arguments, is generated from the struct tags on the handler's input type, here `StockInput`. The handwritten JSON can be deleted.